**`pipeline(items, stage1, stage2, ...)`**

`pipeline()` is one of the building blocks of a Claude Code dynamic workflow script, the JavaScript file Claude writes to orchestrate subagents.

```javascript
pipeline(items, stage1, stage2, ...)
```

It takes a set of items and a sequence of stages, and it runs each item through those stages independently. As a result, item A can be in stage 2 while item B is still in stage 1.